Count the client tool calls to know how many results to send. If a Claude Messages API response asks your code to run two tools and also includes a web search that has not run yet, your user message answers two calls, not three. The Claude API executes the waiting search on its own as Claude's unfinished turn continues. Each answer is a `tool_result` block matched to a client `tool_use` block, with no other content in the message.